Every one of the 15,000 requests in a parts distributor's nightly bulk job repeats the same long category manual before a two-line part description. To cut spending, the developer has been trimming the manual by hand, and useful rules keep disappearing with each cut.

Prompt caching addresses the repetition. A prompt prefix is the opening portion of a prompt, and here the manual is a prefix that all requests share. With the Message Batches API, prompt caching can reduce cost and latency by caching prefixes shared across the requests in a batch. The developer restores the full manual, keeps it as the common opening of each request, places the part description after it, and uses prompt caching on that prefix.

Cache hits in a batch are best-effort, because asynchronous requests can be processed concurrently and in any order. A cost estimate should not assume that every request gets a hit.